**Required and optional headers when reading Claude Code managed settings configuration**

Of the two Anthropic headers defined for `GET /v1/organizations/claude_code/managed_settings/configuration`, one can be omitted and the other cannot. Because this Claude API endpoint is a beta for Claude Enterprise organizations only, each request has to opt in by sending the value `ce-claude-code-managed-settings-2026-10-06`, and leaving it out produces a `404`. The header that holds it, typed as an array of beta values, is `anthropic-beta`. The header that a caller may skip, typed as a single string, is `anthropic-version`.